A marked placeholder, in the Claude for Manufacturing plugin, is a rate recorded at onboarding together with its assumption because the person answering did not know the real value. The quote-build skill tells Claude to price on such a rate. Every line the rate touches, and the sheet itself, must then carry the label "placeholder rate — not confirmed". The skill reasons that the plant supplied the figure and has seen it, which makes it the plant's number until the real one arrives.